Two colleagues share a desk: one closes deals with existing opportunities, and the other opens conversations with new prospects. They ask Claude about the same company and wonder why the emphasis should differ between their answers.

The partner-built Common Room plugin ties framing to the Persona stored in `Me`, Common Room's object for the authenticated user. Its `Me` context guide says outputs for an AE or AM (Account Executive or Account Manager) should focus on pipeline, deals, expansion and close timelines. For an SDR or BDR (Sales Development Representative or Business Development Representative), the focus should be prospecting, warm signals and first-touch outreach. If the closer's Persona is AE and the prospector's is SDR, the guide directs Claude to frame one answer around deal progress and the other around making first contact.